The On-Call Kit's TAG-SETUP.md contains a template message for a team to paste to its Claude organization Owner when requesting Claude Tag (@Claude in Slack). It asks for read-only connections, and for the pager it specifies "read incidents only — no paging permission yet". It also asks for a spend limit. For teams without a number, it suggests that a few hundred dollars is a common ceiling for a pilot month and notes that the pilot itself measures the real figure.